# Post-launch retrospective: a study-coach app on Claude Opus 5.6

The first week of our Python app, built on the Anthropic SDK, produced four lessons about the Claude API.

**A 404 on deploy.** The production config held a misspelled model ID, and the SDK raised `anthropic.NotFoundError`. Correcting the string to `claude-opus-5-6` ended it.

**A 401 after a key leaked.** The prototype had its API key written into a committed file. A key in code can leak and lead to a 401, which is what we got. The replacement key is read from the `ANTHROPIC_API_KEY` environment variable.

**A retry loop we didn't need.** One of us had wrapped every call in a handler for 429 and 5xx responses. The Anthropic SDKs retry those automatically with exponential backoff, so we deleted the wrapper and adjusted `max_retries` from its default of 2. A 429 from reaching the monthly spend cap remains unretryable until access resumes.

**A 400 in long sessions.** To keep the coach on topic, the app inserted a reminder into each turn and removed it on the next. That counts as editing history, and Claude Opus 5.6 rejects edited history replayed with thinking blocks on every account: `Invalid signature in thinking block ... bound to a different conversation`. We made the transcript append-only. Per-turn nudges became turn-scoped `clear_at` reminders, which we never delete. New instructions arrive as mid-conversation `role: "system"` messages, and changes to tools as tool-change messages. Server-side context editing and summary-only compaction took over from the client code that used to trim old turns.